**Why hook context doesn't show in the transcript**

Context that a Claude Code prompt hook adds produces nothing visible in the transcript, even when it worked. It is injected as a system reminder that starts with the hook's name, and Claude reads it from there. Check the debug log to verify that it arrived. This holds for both ways a `UserPromptSubmit` hook can supply context when it exits with code 0: printing plain text to stdout, or returning JSON with an `additionalContext` field when more control is needed.